`managedMcpServers` is the Claude Code setting (v2.1.259 or later) that gives every user in an organization a set of remote MCP servers while they keep their own. Claude Code reads it only from an admin source, such as server-managed settings or a managed settings file. Placed in a user, project, or local settings file, or in the per-user Windows registry (HKCU), the key is ignored, because those are locations users can edit. When the provided servers don't reach users, the location of the key is one of the first things to check.